**Is `startswith("web_search")` okay for spotting Anthropic's tools?**

*Seems more future-proof than pinning a date. Or I could use the toolset name.*

Avoid both. In an Inference hooks tool call frame (Claude Enterprise only), `tool_info.tool_type` is the versioned type of a tool that Anthropic defines, for example `web_search_20250305`. Compare the whole string exactly; don't extract a name or a date from it. In Python:

```python
is_web_search = block["tool_info"].get("tool_type") == "web_search_20250305"
```

The `.get` matters, because `tool_type` is on every platform tool but only some client tools. `toolset_name` is a name for the server or group of tools that a tool belongs to. It appears on only some tools and isn't a stable identifier.